**Where in the cluster can I see what my MCP server returned for a call that came through the tunnel?**

Read the log of `mcp-proxy`, the proxy in the Claude Enterprise tunnel stack. On Kubernetes with the `mcp-tunnel` namespace, run this within 2 minutes of the test tool call, since `--since=2m` limits the output to that window:

```bash
kubectl -n mcp-tunnel logs -l app.kubernetes.io/component=gateway \
  -c mcp-proxy --prefix --tail=-1 --since=2m | grep "request completed"
```

Pick out the line whose `request_host` holds the connector's hostname, such as `docs.abc123.tunnel.anthropic.com`. The `status` field on that line is your MCP server's response. A `200` or `202` at the time of the request means the tunnel works, `401` before sign-in is normal, and a missing line or another status means the request failed somewhere.